Picture two failed eval cases in a Claude-powered app, both lacking the same kind of answer. In the first, the fact appears nowhere in the content being tuned, and the transcript records the model hunting for it or guessing. In the second, the fact is written down, yet the model did not reach it. Adding content repairs only the first case; the second needs the material rearranged or its routing fixed. The `/claude-api hillclimb` workflow files the first under artifact gap and the second under structural.